One URL at a veterinary scheduling service receives every notification about its agents, and the current handler guesses what happened by searching the body for keywords. The Anthropic Go SDK gives Claude Managed Agents webhooks a proper place to branch. Once `client.Beta.Webhooks.Unwrap` has verified the signature with `ANTHROPIC_WEBHOOK_SIGNING_KEY` and parsed the payload, the kind of event is found in `event.Data.Type`, and the handler switches on that field.

```go
event, err := client.Beta.Webhooks.Unwrap(rawBody, r.Header)
if err != nil {
    http.Error(w, "rejected", http.StatusBadRequest)
    return
}

switch event.Data.Type {
// add one case for each kind of event the service handles
default:
    log.Printf("unhandled webhook: %v", event.Data.Type)
}
```

`rawBody` is the raw request body and `r.Header` holds the request headers. The type sits under `Data`, and the switch comes after `Unwrap`, so the routing works on a verified, parsed event.